The close-management skill in Anthropic's finance plugin gives five retrospective questions to ask after each month-end close:

1. What went well this close that we should continue?
2. What took longer than expected and why?
3. What blockers did we encounter and how can we prevent them?
4. Were there any surprises in the financial results we should have caught earlier?
5. What can we automate or streamline for next month?